# Glossary: the terms behind Claude's thinking-block binding error

These terms appear when the Claude API rejects a request over a `thinking` block on a model with preserved thinking.

**Prefix check.** The test applied to a thinking block that is sent back to Claude. It examines the content placed before the block. A block fails when that content changed after Claude wrote the block, or when a thinking block sitting between others was omitted or moved.

**"A different conversation."** The error's phrase for different preceding content. Session and user identity play no part in the comparison.

**The 400 error.** It starts with the block's position and ends with a suggestion:

```text
messages.1.content.0: Invalid `signature` in `thinking` block. The block is bound to a different conversation. Remove the block, or set `thinking.block_binding.prefix_mismatch_behavior` to "drop_block".
```

The first suggestion understates the work, because removing just the named block does not resolve the failure.

**`"drop_block"`.** A value of `thinking.block_binding.prefix_mismatch_behavior`, available with the beta header `anthropic-beta: thinking-binding-controls-2026-08-01`. The API discards invalid thinking and lets the request succeed. Suppose a change invalidates blocks 1 and 2 and the request is rejected. Each later request that carries `"drop_block"` loses 1 and 2 again, while blocks 3, 4 and onward are kept once produced.

**`input_transformations`.** The array that lists each block the API dropped from a request.

**Supported models.** The fix is stable for claude-fable-5-2, claude-fable-5-1, claude-mythos-5-2, claude-mythos-5-1, claude-opus-5-6, claude-opus-5-5, claude-sonnet-5-6, claude-sonnet-5-5 and claude-haiku-5-5.

**Supported platforms.** It is stable on the Claude API, Amazon Bedrock (bedrock-runtime included), Claude Platform on AWS, Claude Models on Google Cloud in both the Anthropic managed and Google managed forms, and Microsoft Foundry.